**How large should `max_tokens` be for a compaction request?**

*Summaries are short, so I set a small `max_tokens` on my Claude API compaction call. I thought thinking was counted separately anyway. Is a low limit fine?*

A low limit is risky. On an on-demand compaction request (beta header `compact-2026-09-04`), `max_tokens` bounds the entire call, and any thinking done before the summary counts against it. A call that hits the limit returns no summary, so allow space for a long one. Anthropic's Python example for `claude-opus-5-6` uses `max_tokens=16000`. Claude Opus 5.6 produces long summaries, so give it at least 16,000. With that model at the `xhigh` or `max` effort level, use at least 64,000 and stream the response.